**How do I add a plan mode or read-only mode to my agent without wrecking preserved thinking on Claude Mythos 5.2?**

Leave the tool list and the system prompt as they were, and express the mode through additions to the conversation. On the Claude API, preserved thinking binds each thinking block's `signature` to the `system` prompt, the set of `tools` and the earlier messages, so swapping either of the first two in place invalidates the reasoning produced so far.

Two changes replace the swap. Use `tool_removal` to withdraw tools the mode shouldn't have, and `tool_addition` to offer them again. Then deliver the mode's instructions as a message appended to the conversation. The same approach applies to the other preserved thinking models, such as Claude Fable 5.1 and Claude Haiku 5.5.